The pytanie-prawne skill of the Lawtern plugin for Claude answers legal questions under Polish or EU law. Fields named in the marketplace listing include civil, labor, real estate, inheritance, family, criminal and petty offenses, consumer, tax, administrative and data protection law. The same listing states that Lawtern's answers are informational and do not constitute legal advice.